**Q: I want one Claude Platform federation profile baked into my image and a different workspace per deployment. Possible?**

Yes, if you leave `workspace_id` out of the profile. A profile is a named configuration file, and once one is loaded, environment variables fill in whichever fields it omits. Each deployment can then supply its own value:

```bash
export ANTHROPIC_PROFILE=production
export ANTHROPIC_WORKSPACE_ID=wrkspc_...
```

The gap-filling works in one direction only. A field that the profile sets explicitly is never overridden by the environment. Should the baked-in file contain `workspace_id`, `ANTHROPIC_WORKSPACE_ID` has no effect on that field, and the Workload Identity Federation (WIF) exchange uses the profile's workspace.